**Key policy coverage of the workspace on Claude Platform on AWS**

The key policy of a customer-managed encryption key (CMEK) has to cover the workspace, or attaching fails on Claude Platform on AWS. If the policy lists workspaces, add this workspace to each list. A workspace that doesn't exist yet can't be listed, so create a new workspace without the key and then add it to the policy. If the policy doesn't list workspaces, check that the `aws:SourceArn` condition matches this workspace's ARN, and don't remove that condition.